**Isn't the Compliance API basically a backup? I figured I could skip exports and fetch old content whenever I want.**

It isn't a backup of removed content. The Compliance API can't return content that your organization's retention policy has removed, and it can't return content that was hard-deleted through the Compliance API itself. A hard delete, issued through a `DELETE` endpoint, is permanent and has no recovery window.

Timing matters in both cases. Export chat and file content before the retention window expires if you need it for longer, and retrieve and archive the target content before any workflow issues a hard delete. For content that will still exist when you need it, direct API retrieval works without a parallel copy.